**Choosing a skill distribution method by audience**

Who needs a Claude Code skill determines how it should travel. If the audience is the team working in one codebase, commit the skill to the Git repository. For people in other repositories or in the wider community, package the skill in a plugin and distribute that plugin through a marketplace. When everyone in an organization must have it, an administrator deploys it through enterprise managed settings. Those three routes are Claude Code's main methods for sharing skills.